**Q: When a new regulation comes out, is there anything in the claude-for-legal privacy plugin that compares it with the policy we already have? And what do I get back?**

The command for that is `/privacy-legal:reg-gap-analysis`, part of the privacy-legal plugin in Anthropic's claude-for-legal repository. It diffs a new regulation against your team's policy, meaning it compares the two to find where they differ.

```
/privacy-legal:reg-gap-analysis
```

You get two things back. One is the gap list, and the other is a remediation plan that comes with owners and deadlines. Like the plugin's other outputs, the result is a draft that a lawyer reviews and verifies.